Claude for Foundation Models is a beta Swift package that makes Claude available as a server-side language model inside Apple's Foundation Models framework. Its feature set is bounded by Apple's design: it surfaces the Messages API capabilities that the Foundation Models provider protocol can express. When a Claude API feature has no representation in that protocol, the package offers no way to use it. Stop sequences and token counting are two of the capabilities left out for this reason.